A dashboard that charts a single input number for each Claude Managed Agents (beta) session will miss cached input if that number is `input_tokens`, which holds uncached input only, across all model calls. The rest appears elsewhere in the session's `usage`. Tokens read from the prompt cache are in `cache_read_input_tokens`, and cache-creation tokens are in `cache_creation`, broken down by cache lifetime. Total output across all model calls is in `output_tokens`.